**Q: Our startup script warms the prompt cache before traffic arrives. We're adding a thinking budget on Claude Opus 4.5, so I'll just copy it into the warm-up request too, right?**

That won't work. Cache pre-warming on the Claude API uses a request with `max_tokens` set to 0, and such a request can't carry a thinking budget. Extended thinking, the deprecated mode that pairs `thinking.type: "enabled"` with `budget_tokens`, requires a budget of at least 1,024 tokens that is also less than `max_tokens`. No value satisfies both conditions when `max_tokens` is 0. As a result, cache pre-warming doesn't work with extended thinking.